Overall results of a hillclimb eval on Claude Platform have one home in `state.json`. A markdown write-up goes in `narrative`, the id of the best variant in `best_variant`, and the id of the headline metric in `headline_metric`. Scores for the three splits go in `test`, `val` and `train`, each a `SplitScore`. An adapter may fill in any of the six or none, and may drop their parent object, `summary`, altogether.